While scanning logs from a beekeeping advice app on Claude Sonnet 5.5, a developer finds successful responses carrying records like this one and isn't sure how to count them:

```json
{
  "input_transformations": [
    {
      "type": "thinking_mismatch_allowed",
      "path": "messages.1.content.0",
      "reason": "prefix_binding_mismatch"
    }
  ]
}
```

The `input_transformations` array appears because the app sends the Claude API beta header `thinking-binding-controls-2026-08-01` with `prefix_mismatch_behavior` unset. A `thinking_mismatch_allowed` entry marks one thinking block that failed the prefix check and still reached Claude. That check compares `system`, `tools` and earlier messages with what came before the block when Claude produced it.

The API writes one entry per block, so three entries in a response mean three failing blocks in a single request. This example names its block with the `path` `"messages.1.content.0"`. Such blocks are billed, and Claude Sonnet 5.5 works from reasoning about content that has since changed.